Optional resources on a Claude Managed Agents scheduled deployment (beta), which starts agent sessions on a cron schedule, come in four kinds: files, GitHub, memory stores and vaults. The environment type restricts two of them, since `file` and `github_repository` resources need a cloud environment. Memory stores can be attached when the deployment targets a self-hosted environment too. For that combination, use the API or the SDK, because the Claude Console deployment form does not currently offer it.